A product manager notices that her developers spend much of each sprint maintaining the machinery that runs their AI agent, while the features customers ask for wait. She wants to know what a team gains by handing that machinery off.

Greptile, an AI code review company, did so by adopting the Claude Agent SDK. Co-founder and CEO Daksh Gupta described the effect: "The Agent SDK has allowed us to ship faster with far more cost effectiveness and allows us to focus deeply on building specialized tooling." Greptile no longer spends that engineering time maintaining harness infrastructure, the orchestration layer around the model. According to Anthropic's case study, the time goes into three kinds of tooling that make code review useful: better codebase understanding, smarter similarity detection and richer git history analysis.